Candidates at Fatima's company often move to the Offer stage late in the evening, and she starts each morning scanning the hiring folder to see who needs paperwork. She already has a custom skill, `/offer-package`, that builds the materials, but she has to launch it herself.

A scheduled task in Claude Cowork removes that step. She can open Scheduled in the sidebar, or simply ask Claude:

```
Set up a scheduled task for weekdays at 9am: check the hiring folder for candidates who moved to Offer overnight, run /offer-package for each, and write the email draft, filled offer, and HTML deck to Hiring/<role>/offers.
```

Each weekday morning the package is then ready before she opens the folder. There is a condition when the task uses a folder on her computer: the machine must stay on and awake, with the Claude desktop app open, so that Claude can access it.